Gate 1 of the QuickDesign skill (anthropics/claude-plugins-community) is a plan summary shown before any paid generation. Claude first resolves the inputs: uploads, prompt and model selection. The summary then lists type, model, references, style, script length with segments, voice continuity and estimated cost in credits (cr). The skill's sample ends this way:

```
Estimated cost:
  Seg 1 R2V (12s, 1080p):  480 cr
  Seg 2 R2V (12s, 1080p):  480 cr
  Total Seedance:          960 cr

OK to proceed, or want to adjust duration / resolution / audio / aspect?
```

Claude waits for "yes / proceed / go" or a tweak, and silence does not count as consent.